A beta name placed in an HTTP header is not where Amazon Bedrock's InvokeModel API looks for it. This matters for anyone calling Claude on the `bedrock-runtime` endpoint, where requests from both the `ant` CLI and the Anthropic SDK go through InvokeModel. Beta names, such as `compact-2026-09-04`, belong in the body of the request, in an array named `anthropic_beta`.